**Forced tool use on `claude-opus-5-6`**

Forced tool use, in which a request obliges the model to call a tool, is a setting that can return a 400 error on Claude Opus 5.6. It belongs to a group of risky request settings for this model that also includes prefill and sampling parameters. Code that relies on forcing a tool call should be checked against the "Request requirements" part of the Claude Opus 5.6 migration guide, at https://platform.claude.com/docs/en/models/opus-5-6/migration-guide#request-requirements.